# File events in the Compliance API activity feed

The Claude Compliance API lists an organization's activities at `GET /v1/compliance/activities`. Several activity types describe what happened to files, and each is identified by its `type` value.

**Denied access.** `claude_file_access_failed` means that a user was refused access to a file in Claude.ai. The record identifies the file by `claude_file_id`, a value such as "claude_file_01HX...". If the user reached the file through an artifact or a project, `claude_artifact_id` or `claude_project_id` says which one.

**Files going out.** `claude_file_exported` covers two situations. In the first, a file is exported from Claude to an external storage destination. In the second, a person uses a Claude app to download a file from the sandbox of a chat, and that chat can be their own or one shared with them. Several files downloaded at once produce a single activity. A download made by file ID falls under a different type, `claude_file_viewed`.

**Files coming in.** `claude_file_imported` means that Claude downloaded a file, or part of one, from a connector, which is an MCP server. `mcp_server_id` names that connector, and `size_bytes` is the size of the whole file. `claude_chat_id` is null when the download wasn't for a chat, and also when the chat is incognito or couldn't be confirmed.

**Labeled files.** `claude_file_text_extracted` records that text was extracted from a file a user added and that the file had a Microsoft Purview sensitivity label. Its `purview_sensitivity_labels` field takes one of four forms: Found, NotApplicable, Unreadable or NotChecked. The original file is not kept, so this record names no file. When the same file is also uploaded, the upload gets its own separate record.